Your own judgment that outside users can't prompt the model doesn't release a Claude Platform company from the Platform Zero Data Retention terms. The Anthropic account team has to confirm it, and the confirmation must be that the company has no other kind of offering. The company should also ask about the number of user profiles, the way to separate traffic, and how the eligibility check applies. With that confirmation, the terms aren't needed for what are called non-promptable offerings.